Code that checks whether the Compliance API is on for an organization should read the nested value `state.type` from the Claude API's `GET /v1/organizations/compliance_settings` response, because `state` itself is an object rather than a string. A response looks like this when the API is on:

```json
{"state": {"type": "enabled"}, "type": "compliance_settings"}
```

The variant with `"type": "enabled"` is called `ComplianceSettingsStateEnabled`, and the variant with `"type": "disabled"` is called `ComplianceSettingsStateDisabled`.